Front-end developer Amara has a recording of a long customer visit in which a form stopped working at some point. She doesn't want to scrub through the whole thing, and she doesn't want Claude to load every detail of it either.

The Fullstory connector lets Claude handle this in two steps, which its listing describes as mapping a session and then zooming to the moment. Claude first reads a compact timeline of the visit. It then jumps to the timestamp where things broke and pulls the screenshot, the DOM (the page's element structure) and a before/after screen diff. Fullstory says this approach keeps context light, since only the relevant moment is fetched in detail. Amara asks Claude to find where the form failed in that session and gets those artifacts back.